A hobbyist building a reading assistant assumes that once his agent has taken notes on a file, the file's text somehow falls out of the conversation. His token counts keep rising anyway.

Nothing leaves on its own. An agent calling the Claude API without context management only accumulates. In the baseline run of the Claude Cookbook context engineering notebook (March 20, 2026), context went 1,058, 166,043, 168,242, 332,821 and 335,279 tokens over five turns. The final size matched the peak, and zero context events (clearing or compaction) fired.

Reducing context takes a feature: compaction condenses the conversation into a summary, and tool-result clearing drops old tool output. Apparent dips can mislead, because `usage.input_tokens` excludes cached tokens. The notebook's Python code counts everything:

```python
u = response.usage
total_in = (
    u.input_tokens
    + (getattr(u, "cache_read_input_tokens", None) or 0)
    + (getattr(u, "cache_creation_input_tokens", None) or 0)
)
```